**I want my cached Claude prompt to last an hour. Do I change `ephemeral` to some other cache type?**

Leave `type` as `ephemeral`. In the Claude Messages API, a 1-hour TTL (time to live, meaning how long the cached prompt lasts) comes from adding a `ttl` field with the string value `"1h"` to the `cache_control` marker:

```json
"cache_control": {"type": "ephemeral", "ttl": "1h"}
```

Applied to a shared system prompt in a raw HTTP request body, it reads:

```json
"system": [
  {"type": "text", "text": "<large shared prompt...>", "cache_control": {"type": "ephemeral", "ttl": "1h"}}
]
```

The placement rule for the marker still applies: it belongs on the last block of the stable prefix, the leading part of the prompt that your requests share.